**Editing earlier conversation turns and the prompt cache diagnosis**

Suppose an application keeps `model`, `system`, and `tools` the same between two requests to Claude's beta Messages API, but changes an entry that was already in `messages` rather than just adding entries at the end. The history now differs from the previous request at an earlier position. For this situation, the cache diagnosis in the response, `diagnostics.cache_miss_reason`, is the object `BetaCacheMissMessagesChanged`.